**`pdfimages`**

`pdfimages` is the tool named for image extraction in the performance tips of the pdf skill reference (`research-agent/.claude/skills/pdf/REFERENCE.md`) in Anthropic's claude-agent-sdk-demos repository. The reference says it is much faster than rendering pages. Under the same heading it adds a rule about resolution: use low resolution for previews and high resolution for final output.